**Q: If a Claude batch result comes back as `Succeeded` in Rust, I can save the text as a finished answer, correct?**

Not without one more check. In the Claude API Rust SDK, `MessageBatchResult::Succeeded` can hold a message that was refused or cut off. The message's `stop_reason`, which records why generation stopped, separates those cases from a normal finish. Treat `Some(StopReason::EndTurn)` as the normal completion and read the text in that arm:

```rust
if let MessageBatchResult::Succeeded(result) = line.result {
    match &result.message.stop_reason {
        Some(StopReason::EndTurn) => println!("{}", result.message.text()),
        other => eprintln!("Stopped: {other:?}"), // such as refused or cut off
    }
}
```

In this snippet, `line` is one entry from the Message Batches API results stream, and `StopReason` comes from `anthropic::types::messages`.